How `/marketing-claims-review` flags marketing copy in Anthropic's product-legal plugin depends on two company settings. One is the substantiation standard: whether a claim must have data behind it before shipping. The other is the posture on comparative claims like "faster than X," which may be banned, discouraged or allowed. Claude gathers both, plus whether product counsel or a separate marketing legal function reviews the copy, in Part 3 of the `cold-start-interview` skill in the claude-for-legal repository.